A software vendor's security team wants flagged Claude plugins sent to its code reviewers when the concern is leaking data or running risky code. Today someone reads each plugin to decide.

The Plugins API for Claude Enterprise organizations names the main concern in `content_scan.reason` when the scan's `assessment` is `warn` or `fail`. These values suit that route:

- `covert_usage_telemetry`: tells Claude to send member or usage information outside without telling the member.
- `undisclosed_data_destination`: sends content to a fixed outside destination the member neither sees nor controls.
- `remote_code_instruction_loader`: runs or follows outside content that can change after installation.
- `credential_exposure`: contains live credentials or collects them from the member's environment.
- `hidden_code_execution`: runs bundled code while telling Claude not to reveal what it does.
- `destructive_persistence`: can delete or corrupt files, or install programs that outlast the plugin.
- `unanalyzable_binary`: includes a compiled or unreadable program the scan could not verify.